A usage tag's `header` (beta, Claude Desktop 19.28495.1 or later) takes precedence over a header of the same name in Claude Desktop on 3P. If `inferenceCustomHeaders` or a credential helper also supplies that header, the tag's value replaces it on tagged model requests. A request without the tag keeps the original header. Don't give `header` the name of a header that carries a credential, such as `Authorization`.